The `pyvar-derivatives` skill, part of the Pyvar Derivatives plugin in the Claude marketplace, covers several groups of pricing functions, according to its marketplace listing. The listing names Black-Scholes and tree options first, then Heston/SABR/Dupire/rough-vol models. It goes on to exotic Monte Carlo options, bonds and duration, and yield curve functions. These groups are among pyvar's 62 derivatives-pricing functions that the skill runs.